**How does the tool runner know when to stop?**

*I'm looping over `client.beta.messages.tool_runner()` in the Anthropic Python SDK. My guess is that it ends on the first message that isn't a tool request. Right?*

Not quite. Each message's `stop_reason` drives the iteration, and by default there are three cases:

- On `tool_use`, the runner executes the requested tools and sends the results back.
- On `pause_turn` or `compaction`, it sends the turn back unchanged so that the server can resume it.
- On any other stop reason, it yields that final message and stops, without running tools.

So a paused or compacted turn keeps the loop going even though it is not a tool request. The `resumption` beta and `BetaAutoResumeMiddleware` adjust the `pause_turn` case: the first sends the pause's token, and the second makes the runner stop at a pause that reached the middleware's limits.